An events company is writing an FAQ for its internal conversation archive, and the developer needs to answer "which of my Claude apps show up here?"

For Claude Enterprise organizations, the Compliance API's local sessions are those that run on users' machines while they are signed in with their Claude Enterprise account. They come from:

- Cowork in Claude Desktop
- Claude Code in the terminal, Claude Desktop, or an IDE extension
- the Claude Science desktop app
- Claude for Microsoft 365 (Excel, PowerPoint, Word, Outlook)
- the add-ins for Google Docs, Google Sheets, and Google Slides
- the Claude in Chrome extension, for its classic side panel and scheduled shortcuts

Claude Science, the Google add-ins and Claude in Chrome are covered in beta. With HIPAA readiness enabled, only Cowork and Claude Code sessions are returned, and sessions under zero data retention are excluded.